**Q: My MCP client targets 2026-07-28, but an older server returns its resource list with no `resultType`. Should I reject that as malformed?**

No. When a result comes from a server on an earlier protocol version, which doesn't include `resultType`, your client MUST treat the missing field as `"complete"`. That backward-compatibility rule is part of the Model Context Protocol 2026-07-28 schema for `ListResourcesResult`, the result of a `resources/list` request.

The field exists so the client can determine how to parse the result object. The leniency applies only to older servers: any server that implements protocol version 2026-07-28 MUST include `resultType`, for example `"resultType": "complete"`.